Cardboard is an AI video editor listed as a plugin in the Claude marketplace. Its job is to turn raw footage into finished videos, and its listing names social clips, highlight reels, product demos, vlogs and event recaps as examples of what it makes. The listing sums up the plugin in one line: "Edit videos in minutes: upload clips, cut, add titles, preview and export in chat."